A tech lead has added a line to his team's instruction file after every code review for a year. It now runs to about 600 lines, and he notices that the assistant seems to skip conventions written near the middle.

The file is Claude Code's CLAUDE.md, which holds persistent project instructions and is read at the start of every session. The recommended target is under 200 lines per CLAUDE.md file. A longer file has two costs: it takes up more of the context window, and it reduces adherence, meaning the instructions are followed less consistently. He should cut the file back below 200 lines. Instructions that concern only one part of the codebase can move into path-scoped rules in `.claude/rules/`, which Claude Code loads only when Claude works with matching files.